`thinking-binding-controls-2026-08-01`, the beta for Claude's thinking block-binding controls (`thinking.block_binding` and `input_transformations`), has the same name on Amazon Bedrock and Vertex AI, but its location changes. Claude in Amazon Bedrock and Vertex AI read it from a header:

```
anthropic-beta: thinking-binding-controls-2026-08-01
```

Bedrock's InvokeModel API reads it from the `anthropic_beta` field of the request body instead. If the header is rejected, use strip-and-retry.